Twenty minutes before a call, an account executive realizes he knows little about the company he is about to speak with. He wants to learn who the people are, whether there are hints that they are ready to purchase, and what has happened with them so far.

The Common Room connector for Claude covers all three questions. Its Claude marketplace listing says users can research accounts and contacts, surface buying signals and browse activity history, "all through natural language." Natural language means he asks in ordinary sentences. With the connector added to Claude, he could write, "Research this account and its contacts, show me any buying signals, and walk me through the activity history." Account and contact research addresses who they are, buying signals address readiness, and activity history addresses what has already happened.